Claude handles code review and code generation for the many Atlassian customers that are software and IT teams, according to Anthropic's case study on Atlassian. That work often calls for reading across large repositories. Some of these customers go further and hand a ticket from Jira, one of Atlassian's products, straight to a Claude-powered agent, which picks up the work and carries it out.